Values copied from a decoded v2.0 Microsoft Entra token land at two different depths of Anthropic's configuration. The token's `aud`, the GUID that is the Claude API audience app registration's client ID, goes unchanged into the upper level. The managed identity's object ID and the tenant ID go one level further down.

```json
"match": {
  "audience": "<APP_ID>",
  "claims": {
    "oid": "9f8e7d6c-1a2b-3c4d-5e6f-...",
    "tid": "<TENANT_ID>"
  }
}
```

In a federation rule for Workload Identity Federation, those locations are `match.audience`, `match.claims.oid` and `match.claims.tid`.